The extended thinking budget is the token allowance that Claude thinks against when extended thinking is in use. In a Claude Messages API request, the developer supplies it through `budget_tokens`, a required field when the thinking `type` is `"enabled"` (a type that is deprecated). Claude Managed Agents works differently on Claude 4.5 models: it uses extended thinking there with a budget of its own, which is fixed. A developer can neither raise nor lower it, and the agent has no `thinking` field to hold another value.